A real estate office manager has two new agents joining the team that answers a shared line, and one agent is leaving. He asks his IT provider how a script would add the newcomers and take the departing agent off.

In the Zoom Phone API the team is a shared line group, identified in these paths by `slgId`. The Phone reference in the partner-built Zoom plugin (anthropics/knowledge-work-plugins) lists three operations for changing its members:

```
POST   /phone/shared_line_groups/{slgId}/members              addMembersToSharedLineGroup
DELETE /phone/shared_line_groups/{slgId}/members              deleteMembersOfSLG
DELETE /phone/shared_line_groups/{slgId}/members/{memberId}   deleteAMemberSLG
```

The POST adds members, which covers the two new agents. For the departing agent, `deleteAMemberSLG` fits, because it unassigns one member named by `memberId`. A DELETE on the shorter path, without `memberId`, is the different operation `deleteMembersOfSLG`, which unassigns members from the group.